# Choosing a subject check for a Claude Tag gateway

A gateway that lets Claude Tag reach your internal services must check that each identity token belongs to your organization. Skipping this is not an option, since all organizations receive tokens from one issuer. The check works on `sub`, which names a single agent (Claude's identity in one Slack channel) and starts with your Subject prefix, `wimse://identity.anthropic.com/org/<your organization ID>/agent/`, or on `tenant`, which holds the same organization ID.

**Choose an explicit list when your use case allows it.** Accepting only the full subjects of your own agents is the strongest form. A channel's subject can be copied from its **Advanced** tab. The cost is upkeep: an agent ID changes when a Slack channel is deleted and recreated, and it can change when a channel is shared with another workspace in your Enterprise Grid or stops being shared. Each change means updating the list.

**Otherwise use the minimum.** Reject every token whose `sub` does not begin with your prefix, or pin `iss` and `tenant` together.

The choice affects the Control subject, a reserved test identity in your organization that Anthropic uses only for the console's one-time connection check. The gateway must answer 2xx to its token. An exact list has to include it, while a prefix or `tenant` check accepts it automatically. In both cases it maps to no service.

Anthropic's Python sample gateway supports both forms. By default it allows only subjects under `principals`, answers 403 to other agents and logs their full subjects. Add a logged subject only if it starts with your prefix, and remove any listed one that does not. An `organization_principals` entry keyed by your prefix admits every agent in your organization, but the Control subject still needs its own exact `principals` entry.